**Does /channel-report show my all-time best videos?**

It doesn't; the top videos it lists are those of the last 30 days. `/channel-report` is a command in the Windsor.ai for YouTube & Video plugin for Claude, made by Windsor.ai. The command is:

```
/channel-report
```

It produces a YouTube channel report containing views, watch time, subscribers gained and lost, and the top videos of the last 30 days. For looking at other channels, the same plugin has a separate command, `/competitor-channels`, which compares public YouTube channels you follow in Windsor.ai.